On Global-MMLU, a 42-language version of the MMLU test set, four Claude models have these zero-shot scores for Simplified Chinese, Japanese, Korean and Indonesian:

| Language | Claude Fable 5.2 | Claude Opus 5.6 | Claude Sonnet 5.6 | Claude Haiku 5.5 |
| --- | --- | --- | --- | --- |
| Chinese (Simplified) | 99.6% | 99.2% | 98.9% | 97.7% |
| Japanese | 99.5% | 99.0% | 98.7% | 97.4% |
| Korean | 99.6% | 99.0% | 98.5% | 97.0% |
| Indonesian | 99.4% | 99.2% | 98.6% | 97.1% |

Every cell is a share of that model's English score, which means the columns are not a ranking of models.